# Decision guide: which Compliance API call downloads an Artifact's content?

`GET /v1/compliance/apps/code/artifacts` in the Claude Compliance API lists Artifacts, but its `versions` array holds metadata only. The content comes from one of three other calls, and the choice depends on where you found the Artifact and what type it is.

**Did it come from a chat message's `artifacts` field?**
That is a different resource, and the list endpoint never returns it. Use:

```
GET /v1/compliance/apps/artifacts/{artifact_version_id}/content
```

**Is `artifact_type` equal to `claude_docs` or `claude_sheets`?**
A Claude Doc or Claude Sheet is listed with an empty `versions` array and a null `published_version_id`. Its versions contain just the web page that displays it, without the Doc's text or the Sheet's data. Use:

```
GET /v1/compliance/apps/code/artifacts/{artifact_id}/content?multi_file_format=zip
```

**Do you have an entry in `versions`?**
Each entry gives an `id`, a `created_at` and a `name`. Put the `id` into:

```
GET /v1/compliance/apps/code/artifacts/{artifact_id}/versions/{version_id}
```

The array reaches back roughly 20 of the most recently published versions. Earlier ones are not retained.

**What other types should the branching logic expect?**
Besides the Doc and Sheet values, `artifact_type` can be `claude_slides` (Slides), `claude_design` (Design), `claude_design_systems` (a design system), `claude_motion` (Motion) or `claude_dashboards` (Dashboards). `other` stands for a built-in type that has no named value yet. `code` covers a page or site that used no Artifact type at all. It does not identify the originating product, so a `code` Artifact might have come from Claude Code, chat or Cowork.